**Letter to a colleague about to write a first Agent Skill**

You asked where to begin with an Agent Skill, the `SKILL.md` instructions that Claude loads for relevant tasks. Begin by doing the job itself, and let Claude help with the authoring.

Anthropic recommends using two Claude instances. "Claude A" is the expert that identifies what agents need and refines the instructions. "Claude B" uses the Skill for real work and reveals its gaps. You are the third contributor, and you bring the domain expertise. Changes should come from behavior you observed, not from assumptions.

The path has seven steps:

1. Finish a task with Claude A through normal prompting, without a Skill.
2. Pick out the reusable pattern.
3. Have Claude A create the Skill.
4. Check the draft for conciseness.
5. Improve how its information is organized.
6. Try it on similar tasks with Claude B.
7. Iterate on what you saw.

During step 1, notice what you keep explaining, because that context is your raw material. In a BigQuery analysis it might be table names, field definitions, common query patterns, and filtering rules like "always exclude test accounts."

Step 3 is easier than people expect. Claude models handle the Skill format and structure natively, so you need neither a special system prompt nor a "writing skills" skill. A plain request produces `SKILL.md` content with appropriate frontmatter (the metadata block) and body. For example: "Create a Skill that captures this BigQuery analysis pattern we just used. Include the table schemas, naming conventions, and the rule about filtering test accounts."